**`disallowedTools` in a Claude Agent SDK `AgentDefinition`**

`disallowedTools` is an optional array of tool names that are taken out of a subagent's tool set. Besides individual names, it understands patterns for MCP servers. With `server` standing for the server's name, either `mcp__server` or `mcp__server__*` strips all tools of that one server. The broader pattern `mcp__*` strips every MCP tool, whichever server provides it. This TypeScript definition removes Bash and all MCP tools:

```typescript
"code-reviewer": {
  description: "Reviews code for quality.",
  prompt: "You are a code review specialist.",
  disallowedTools: ["Bash", "mcp__*"]
}
```